The ap-processor skill in Anthropic's small-business plugin has Claude draft the vendor-facing message for exceptions that the vendor must answer, namely quantity shorts, missing invoices and charges for undelivered goods. That draft does not send without approval. For how a dispute interacts with a scheduled payment, the skill points to a separate reference file, `payment_run.md`.